**Why does my page look fine on a wide monitor and break on narrower screens?**

Anthropic's article "Build responsive web layouts" (October 10, 2025) traces this to fixed-width elements, inflexible grid configurations or rigid container constraints that can't adapt to narrower screens. It names three common culprits:

- containers with fixed pixel widths instead of `max-width` values
- CSS Grid configurations that use `repeat()` with fixed pixel columns
- absolute positioning that assumes specific viewport dimensions

The article says Claude Code, Anthropic's command-line coding tool, can analyze stylesheets to identify these patterns and suggest fluid alternatives. Its examples are `max-width` with percentage-based constraints and `auto-fit` Grid columns with `minmax()` functions.